Before trusting the identity behind a request from a Claude Code session on your infrastructure, a service has six things to confirm: the value starts with `sk-ant-cc-`, the signature is valid, the issuer `iss` equals `ccr` exactly, the audience `aud` includes your environment, the role in `ccr:role` is correct, and `exp` hasn't passed. The seventh and last step reads the identity from `act`. Together these make up the verification sequence for `CLAUDE_CODE_SESSION_ACCESS_TOKEN`, the JWT issued in self-hosted environments, which Team and Enterprise plans can use in public beta.